**Q: We put a `CLAUDE.md` on our self-hosted runner, and I also added one in my PR branch, but PR Steward ignores both. Where should its instructions go?**

Put them on the repository's default branch. When PR Steward runs in a self-hosted environment, it doesn't load a `CLAUDE.md` or a rules file from the runner. It also skips those files in the runner's checkout of the pull request, which explains why the copy in your branch had no effect. A managed `CLAUDE.md` isn't loaded either. Whatever you want PR Steward to follow in a self-hosted environment belongs on the default branch of the repository it works in.